**Q: "anthropic-skills" is near the top of our plugin analytics. I assume a bunch of our members installed an Anthropic plugin?**

Probably not. When `GET /v1/organizations/analytics/plugins` (the beta Get Plugin Usage endpoint of the Claude API) returns a row whose `plugin_name` is `anthropic-skills`, that is usually not a plugin that members installed. The row gathers use of skills that the Claude desktop app adds to some of the Cowork and Claude Code sessions it runs. Anthropic's built-in skills are one example, and skills enabled on a member's account are another.

Treat the row mainly as a count of skill activity in those desktop-run sessions rather than as evidence that people chose to adopt a particular plugin.